A game studio wants Claude Opus 5.6 to draft dialogue for side characters, but its Claude API calls return 400 errors. The developer learns that the organization's account arrangement doesn't cover this model and looks for a way to use it without changing every project.

Claude Opus 5.6 requires 30-day data retention unless the organization is eligible to use it with zero data retention (ZDR). Legacy ZDR means any ZDR arrangement other than Enterprise Frontier Safeguards ZDR. When a Legacy ZDR arrangement doesn't cover Claude Opus 5.6, the organization can enable 30-day retention for a workspace and call `claude-opus-5-6` from there.

The setting applies to the whole workspace, not to individual requests. The studio can run its dialogue tool in the workspace with retention enabled. Any workload that needs Legacy ZDR must stay in another workspace, on a model that doesn't require retention.